**Q: I've always used the positional command in `mcp-inspector --cli` to launch a server. If I use it with `servers/add`, won't it launch the server too?**

No. For a method such as `tools/list`, the positional command is the stdio server to spawn, and `--server-url` is the HTTP/SSE server to reach. With the MCP Inspector CLI's `servers/add` method, those same arguments take on another meaning: they describe the entry being saved to the catalog, the Inspector's list of saved servers. No connection is made.

```bash
# Connects and lists tools
mcp-inspector --cli node build/index.js --method tools/list

# Only saves an entry
mcp-inspector --cli node build/index.js --method servers/add --server my-server
```

In the second command, `node build/index.js` becomes the target recorded for `my-server`.